**Source file rules for Claude Code artifacts**

A Claude Code artifact, the interactive page Claude Code publishes from a session to claude.ai, is published as HTML. Publishing fails when the page doesn't decode as text, and it also fails when the page contains the replacement character `U+FFFD`. The location of the source file matters too. A file at a path that names a network host is refused without being read, with an exception for mapped drives on Windows.